**Custom tool definition for Claude Managed Agents (Python)**

A custom tool for a Claude Managed Agent is a dict with four keys: `"type": "custom"`, a `name`, a `description`, and an `input_schema` written in JSON Schema. The Claude Cookbook fraud review agent, built on MongoDB Atlas, defines its transaction lookup this way:

```python
{
    "type": "custom",
    "name": "get_transaction",
    "description": "Fetch the full transaction record under review.",
    "input_schema": {
        "type": "object",
        "properties": {"transaction_id": {"type": "string"}},
        "required": ["transaction_id"],
    },
}
```

The dict only describes the tool. The code that performs the lookup runs in the host application when the agent calls it.